Tomás, a data engineer, copied a colleague's fix into his shell profile: `CLAUDE_CODE_SKIP_FAST_MODE_NETWORK_ERRORS=1`. Nothing changed. Claude Code, running behind his company's gateway, still answers `/fast` with "Fast mode has been disabled by your organization", though his admin confirmed that the setting is on.

He has the wrong variable. Fast mode is Claude Code's faster, costlier configuration, and this message can be wrong in two gateway configurations. In one, you authenticate with `ANTHROPIC_AUTH_TOKEN` alone, with no claude.ai login, API key or cached successful availability check. In the other, a proxy intercepts the check and replies with its own page. `CLAUDE_CODE_SKIP_FAST_MODE_NETWORK_ERRORS` applies to neither. The variable that does is:

```bash
export CLAUDE_CODE_SKIP_FAST_MODE_ORG_CHECK=1
```

It makes Claude Code skip the availability check entirely. Its effect is client-side only, so an organization that really has fast mode disabled still gets such requests rejected by the API.